**Q: My understanding is that once Claude Code added conversation resuming, it worked on every install regardless of setup. Any catch?**

There was one. Resuming arrived in Claude Code version 0.2.93, which let you pick up a conversation where you left off with either of two commands:

```bash
claude --continue
claude --resume
```

Version 0.2.100 then made db (database) storage optional, and with that change, missing db support disabled both `--continue` and `--resume`. As of that release, the two flags depended on db support being present.

Version 0.2.93 also gave Claude access to a Todo list that helps it stay on track and be more organized.